A retailer's data loss prevention scanner reads employee claude.ai conversations and crashes on some messages when it loops over attachments: the field it expected to be a list is empty in a different way.

The scanner uses the Compliance API's Get chat messages endpoint, available to Claude Enterprise organizations. Every entry in its `chat_messages` array has an `id`, a `role` of `user` or `assistant`, a `created_at`, and a `content` array of blocks:

```json
{
  "id": "claude_chat_msg_01VnBPkLmtj7YdW5QrXKEA8c",
  "role": "user",
  "created_at": "2026-04-10T08:09:10Z",
  "content": [
    {"type": "text", "text": "Can you help me draft requirements for our new dashboard feature?"}
  ],
  "files": null,
  "generated_files": null,
  "artifacts": null
}
```

Attachments and outputs are listed in three arrays: `files`, `generated_files` and `artifacts` (versioned documents from the assistant). Any of the three can be `null`, so the parser should treat `null` as an empty list before iterating.